Four `ant` commands run back to back in the GitHub Actions job of a weather alert service. The first one succeeds; the rest cannot authenticate, even though they read the same identity token file and nothing else changed.

The cause is how workload identity federation on Claude Platform treats that file's JWT. By default, a JWT with a `jti` claim is accepted only once, and GitHub Actions tokens have that claim. The first command used it up.

There are two ways forward. One is to write a fresh JWT to the path in `ANTHROPIC_IDENTITY_TOKEN_FILE` before each new process and before each refresh. The other suits a sequence of `ant` commands better: use a federation profile, which saves the access token between commands, so each one does not need a new JWT.